`gateway.strategy` sets the rollout strategy for a Helm install of the Claude Enterprise MCP tunnel stack. If you must run at the tunnel client limit, configure it to stop an old pod before starting a new one. Add it under the existing `gateway` key in `values.yaml` and apply the change:

```yaml
gateway:
  strategy:
    type: RollingUpdate
    rollingUpdate: {maxSurge: 0, maxUnavailable: 1}
```

With one replica, this leaves the cluster without a connection during a rollout, and it stays down if the new pod can't connect.